The manifest of a new plugin is located by its path, so a part labeled only `plugin.json` goes unrecognized when files are uploaded one by one to a Claude Enterprise organization. It must be named `.claude-plugin/plugin.json`, and every other file likewise needs its in-plugin path as the part's file name. Tools that cannot control those names should bundle everything into a single `.zip` or `.plugin` archive. Either form goes in the `files[]` field of the Plugins API request `POST /v1/organizations/plugins`.